An IT administrator at a logistics firm has installed the company's root certificate in every laptop's operating system trust store. Claude Code connects fine on machines with the native binary, yet a few npm installs on an older Node version seem to ignore the certificate.

Claude Code picks its certificate authority (CA) sources for TLS connections from `CLAUDE_CODE_CERT_STORE`, a comma-separated list whose default is `bundled,system`. The `bundled` source is the Mozilla CA set that ships with Claude Code. The `system` source is the operating system trust store.

The default already includes `system`, so the list isn't the problem. Claude Code reads the system store only on runtimes that have `tls.getCACertificates`: the native binary, or Node 22.15 or later for npm installs. The administrator should move those laptops to Node 22.15 or later, or to the native binary.